**The options of `client.init()` in Zoom Meeting SDK Web Component View**

In Component View, the embeddable Zoom meeting UI for web applications, `client.init()` prepares a client before it joins a meeting. The Zoom plugin's Component View skill, published in Anthropic's `knowledge-work-plugins` repository, sorts the options of this method into four groups.

*Required.* This group has one member. `zoomAppRoot` is an `HTMLElement`, the container in which the meeting UI is placed. Every other option may be omitted.

*Display.* `language` is a string that sets the UI language and defaults to `'en-US'`. `debug` is a boolean that enables debug logging and defaults to `false`.

*Media.* All four media options are booleans.

| Option | Default | Effect |
|---|---|---|
| `patchJsMedia` | `false` | Auto-apply media fixes |
| `leaveOnPageUnload` | `false` | Cleanup on page unload |
| `enableHD` | `true` | Enable 720p video |
| `enableFullHD` | `false` | Enable 1080p video |

Among these, `enableHD` is the only one switched on by default. A client initialized with nothing except its container therefore has 720p enabled and 1080p disabled.

*Customization.* `customize` is an object holding UI customization options. `webEndpoint` is a string, set to `'www.zoomgov.com'` for ZFG. `assetPath` is a string that gives a custom path for the AV libraries.

The skill's own initialization example overrides three of the `false` defaults and states the default language explicitly:

```javascript
await client.init({
  zoomAppRoot: meetingSDKElement,
  language: 'en-US',
  debug: true,
  patchJsMedia: true,
  leaveOnPageUnload: true,
});
```

Here `meetingSDKElement` is the container, obtained earlier with `document.getElementById('meetingSDKElement')`.